Before going on leave, incident commander Chloe needs her colleague Ben to keep a status page current. So far Ben has been emailing her corrections, which she relays to Claude Code herself.

The page is a Claude Code artifact, a live web page on claude.ai, and on Team and Enterprise plans Chloe can make Ben an editor. She opens the artifact's share dialog from the **Share** control in the page header, adds Ben, and selects **Editor** as his role.

Ben then works from his own Claude Code session. He gives Claude the artifact's URL or attaches it from the `/artifacts` list and describes his change. Claude pulls the current content and republishes it with Ben's changes included. Anyone who has the page open at that moment sees each update live.